Two agents, one for general coding and one for linting, seemed necessary to the developer of a choir sheet-music app. She assumed that Anthropic's built-in tools and her own could not share an agent.

They can. In Claude Managed Agents (beta header `managed-agents-2026-04-01`), the `tools` array of `POST /v1/agents` takes the built-in `agent_toolset_20260401` toolset and `custom` tools side by side:

```json
"tools": [
  {
    "type": "agent_toolset_20260401",
    "default_config": { "permission_policy": { "type": "auto" } },
    "configs": [
      { "name": "web_fetch", "enabled": false },
      { "name": "web_search", "enabled": false }
    ]
  },
  {
    "type": "custom",
    "name": "run_linter",
    "description": "Run the project linter on a file",
    "input_schema": {
      "type": "object",
      "properties": {
        "file_path": { "type": "string", "description": "Path to lint" }
      },
      "required": ["file_path"]
    },
    "permission_policy": { "type": "auto" }
  }
]
```

The permission policy sits in a different place in each entry. The toolset nests it under `default_config.permission_policy` and switches single tools on or off through `configs`. The custom tool has `permission_policy` directly on its object.

Enable `web_fetch` or `web_search` only when the job needs the web. With `auto`, calls can pause for approval: answer `deny` on unwatched runs, and never `allow` every paused call.